**I exported the admin token. Can my API key stay in the environment too?**

*My shell always has `ANTHROPIC_API_KEY` set. I assumed the Ruby SDK would prefer the token for the customer-owned storage admin calls.*

The preference runs the other way. With both variables present, the SDK sends the API key, not the token. Admin API calls for customer-owned storage, part of the Enterprise Frontier Safeguards beta, need an access token with the `org:admin` scope, from an account with the admin role. Put that token in `ANTHROPIC_AUTH_TOKEN` and remove the key:

```bash
export ANTHROPIC_AUTH_TOKEN="<org:admin access token>"
unset ANTHROPIC_API_KEY
```

This isn't specific to Ruby. The Python, TypeScript, C#, Go, Java, PHP and Rust SDKs also choose the API key when both are set.